One result for every request, delivered asynchronously, suits work such as classifying a pile of support tickets with Claude where nobody needs the answers in real time. Each ticket becomes its own Messages API request, all of them are submitted together, and the outputs are read later with a separate result waiting for each ticket. Claude Platform calls this feature batch processing, and a group of requests submitted this way is a Message Batch.